**Six names for a complete telemetry destination write deny**

These `aws-external-anthropic` actions together cover every write route under `/v1/organizations/telemetry_destinations` on Claude Platform on AWS, and denying all of them blocks those writes:

```text
CreateAccountTelemetryDestination
UpdateAccountTelemetryDestination
DeleteAccountTelemetryDestination
TestAccountTelemetryDestination
AddTelemetryDestinationWorkspace
RemoveTelemetryDestinationWorkspace
```

A shorter policy that denies `aws-external-anthropic:Create*`, `Update*` or `Delete*` is incomplete, because it still allows workspaces to be added to destinations and removed from them.